A developer moves a script from one workspace's Developer API key to another's and starts getting a 404 `not_found_error` from the Claude API. One possible cause is a leftover header that still names the first workspace. A key scoped to a single workspace works nowhere else, so the named workspace is out of its reach. Either change `anthropic-workspace-id` to the ID of the new key's workspace, or drop the header, since a key with this scope doesn't require it.